**Updating the policy in the AWS console**

*I have the new policy JSON for the key we use with Claude, but I rarely touch AWS KMS. How do I apply it to the key that already exists?*

You edit it in the AWS KMS console at https://console.aws.amazon.com/kms. For an existing key used as an Anthropic customer-managed encryption key (CMEK), the steps are:

1. Open the key and click the **Key policy** tab.
2. Click **Switch to policy view** if that option appears.
3. Click **Edit**.
4. Replace the JSON with your new key policy.
5. Click **Save changes**.

The second step is conditional, so if you don't see **Switch to policy view**, go straight to **Edit**.